**One request in, one answer out. Is an agent product overkill for that?**

*I'm summarizing meeting notes. No back-and-forth, and I want to control precisely what gets sent.*

The Messages API is the fit here. It is direct access to Claude models, and its strengths are the two things you described: single-turn responses and low-level control. Claude Managed Agents, the prebuilt agent harness, is aimed at complex, long-running agents instead.

Know what you take on if the summarizer grows. On the Messages API you write the tool loop yourself, you manage the conversation history, and you bring your own sandbox if one is needed. All three of those jobs stay with your code in exchange for that control.